Priya administers her company's Claude organization. She has the ID of one local session and wants to read that conversation from beginning to end, without asking a colleague to copy the turns out by hand.

The Claude Compliance API has an endpoint for this, called "Retrieve local session messages". It returns the transcript of a single local session, which Priya names in the `local_session_id` path parameter:

```
GET /v1/compliance/apps/sessions/local/{local_session_id}/messages
```

The request takes an `anthropic-version` header, and `x-api-key` is an optional header. With no query parameters, the transcript arrives oldest-first, so the turns in the response's `data` array already run in reading order. Each call covers one session, so Priya sends a separate request for every session ID she wants to read.